**Is `cosign verify` alone enough for an MCP tunnel release, or am I missing a step?**

You also need the provenance check. For a Claude Enterprise MCP tunnel release, use cosign 3 or later and run both `cosign verify` and `cosign verify-attestation --type slsaprovenance1` on the chart, the gateway image and the client image, each referenced by digest. Replace the placeholders with the digests from the MCP tunnel releases page.

```bash
(
  set -- \
    --certificate-identity-regexp '^https://github\.com/anthropics/(mcp-gateway|tunnel)/\.github/workflows/publish\.yml@refs/heads/main$' \
    --certificate-oidc-issuer https://token.actions.githubusercontent.com
  for REF in \
    us-docker.pkg.dev/anthropic-public-registry/charts/tunnel@<chart-digest> \
    us-docker.pkg.dev/anthropic-public-registry/images/tunnel-gateway@<gateway-digest> \
    us-docker.pkg.dev/anthropic-public-registry/images/tunnel-client@<client-digest>
  do
    cosign verify "$@" "$REF" > /dev/null &&
      cosign verify-attestation --type slsaprovenance1 "$@" "$REF" > /dev/null &&
      echo "Verified $REF" || exit 1
  done
)
```

Deploy only when the output has three `Verified` lines. With fewer, don't deploy the release.